**I'm new to this. What did YMCA South Australia put into its custom Claude skills, and why bother building them?**

YMCA South Australia built more than 20 custom skills for Claude, and they encode the organization's knowledge, brand standards and operational procedures. Anthropic's case study describes this use as institutional knowledge capture. Once written into skills, the knowledge is documented, consistent and accessible, where it would otherwise rely on individual staff members. The practical payoff is continuity: when someone goes on leave or moves roles, the skills still hold what the organization has recorded.